Scanning the starting models in the Claude Opus 5.6 migration guide, a volunteer who maintains a public library's book-recommendation kiosk can't find hers. The kiosk's Messages API code uses an Opus model older than Claude Opus 4.1, and its overnight cataloging job uses a Sonnet model older than Claude Sonnet 5.

Each case has a route. For an Opus model before Claude Opus 4.1, she selects Claude Opus 4.1 and follows its changes and checklist. Among them: thinking is always on in Claude Opus 5.6, and the model rejects thinking budgets, sampling parameters, and prefill (ending `messages` with a prefilled assistant turn).

The cataloging job takes an extra step. For a Sonnet model before Claude Sonnet 5, she first follows the Claude Sonnet migration guide, because the Claude Opus 5.6 guide covers Sonnet starting points only from Claude Sonnet 5 onward.